Message threads complement prompt caching on the Claude API and don't replace it. Their target is a specific wait: a long, growing conversation that would otherwise be uploaded again on every call. Three kinds of workload are a poor fit. A task that makes only one call is the first. Code that rewrites the conversation history is the second. The third is a workload that needs context editing or compaction.